**Q: Deadline hit on a bash tool command. Cleanup steps, in order?**

Three steps, all done by your application, since it owns the shell behind the Claude API's bash tool (`bash_20250124`). First, stop the shell along with every process the command started. Second, restart the session so later commands have a working shell. Third, tell Claude what happened: return a `tool_result` block in a `user` message, with the timeout message as `content` and `is_error` set to `true` so the call is marked as failed.

```json
{
  "role": "user",
  "content": [
    {
      "type": "tool_result",
      "tool_use_id": "toolu_01A09q90qw90lq917835lq9",
      "content": "Error: command did not finish within 30 seconds",
      "is_error": true
    }
  ]
}
```